A coder who needs detailed Medicare Part B billing guidance with CPT/HCPCS codes and ICD-10 requirements is served in Claude by `search_articles`. If the question is about a regional policy from a Medicare Administrative Contractor (MAC), the matching tool is `search_lcds`, named for Local Coverage Determinations. Local policy changes that are still pending turn up through `search_proposed_lcds`. All three belong to the local coverage group in Claude's CMS Coverage connector.